`id`, `accessed_at`, and `created_at` identify and date each `anthropic_access` activity, the Access Transparency event on the Compliance API Activity Feed. The string `id` is unique to the activity. `accessed_at` gives the time of the access, which might precede the activity's appearance in the feed. `created_at` gives the time Anthropic recorded the event; visibility usually follows shortly, though it can lag. Both times are RFC 3339 strings:

```json
{
  "id": "activity_013b013744txqZtFHLUaRqLr",
  "created_at": "2026-06-08T17:12:09.812446Z",
  "accessed_at": "2026-06-08T17:12:06.478035Z"
}
```